**Troubleshooting: Claude Shows the Old Look Instead of the New Look**

*Symptom:* You expect the new look, the beta layout for Claude on the web and Claude Desktop, but the old layout appears.

**Confirm which layout is active.** Click your initials or name in the lower left corner. "Back to the old look" in that menu means you have the new look. If "Try the new look" is there, select it. Without that option, you have nothing to turn on.

**You just signed in or are on a new device.** The old look can appear the first time Claude loads after sign-in, or when you use a new device. Reload the page, then open a new chat.

**You opened a shared artifact link.** These links open with the old look.

**You switched back earlier.** Your layout choice and sidebar setup are saved to your account, so going back to the old look on one computer also switches your other devices, including an iPhone or iPad. To return, choose "Try the new look" from the account menu in each browser where you switched back.

**Your plan isn't covered.** Team and Enterprise plans don't have the new look. It is offered on Free, Pro, Max, and Ultra, and the rollout on those plans is gradual.

**Your browser or app isn't covered.** The new look needs a recent Chrome, Edge, or Firefox, Safari 26 or later on Mac, Claude for Mac, or Claude for Windows or Claude Desktop for Linux (version 6.0 or later). It is unavailable in Claude for Android and in phone or iPad browsers.